A real estate listing tool was prototyped in the company's longtime Anthropic organization, which had been let in early on a capability still in limited testing. The developer is porting the tool to Google Cloud and assumes the early access follows the company.

Access belongs to an organization. Setting up Claude Models on Google Cloud (Anthropic managed), the Claude API run by Anthropic and reached through a Google Cloud project, creates a new Anthropic organization for the project. It is separate from any Anthropic organization the company already has, including a Claude Enterprise organization.

Some beta features are open only to selected organizations. To use one of those here, the organization that setup created needs its own access. The developer should check which of the tool's beta features are restricted this way and confirm that the new organization has access before moving traffic over.